`diagnostics: null` is the only result cache diagnostics returns for a first turn, the Claude Messages API request sent with `previous_message_id: null`, since no earlier request exists for comparison. `cache_read_input_tokens` is normally zero on that turn too, as the prompt cache is being written and not yet read. Neither value calls for troubleshooting. In Python, the first-turn argument to `client.beta.messages.create` is:

```python
diagnostics={"previous_message_id": None}
```